Yuki tutors mathematics online and wants a small app that makes a fresh Zoom whiteboard before each lesson and removes it afterward. One permission looks close, but its description mentions only updating and trashing, so she doubts that it can create anything.

The associated APIs answer the doubt. In the classic OAuth scopes reference of the Zoom plugin, held in Anthropic's knowledge-work-plugins repository, the scope `whiteboard:write` is described as "Update or trash my whiteboard". A scope is a named permission granted to an app, and this one is associated with two APIs: Create a new whiteboard and Delete a whiteboard. Those two match both steps of Yuki's routine.

Despite the word "Update" in the description, no update API is listed under `whiteboard:write`. Update whiteboard basic information appears under `whiteboard:write:admin`, which also lists Delete a whiteboard.